**Q: My SKILL.md frontmatter has more than just name and description. When I expose it as an MCP resource, is there anywhere to surface the extra fields, or do they get left off?**

There is a place for them: the resource's `_meta` object. SEP-2640, the Model Context Protocol (MCP) Skills Extension proposal (created 2026-04-23, Final), maps the frontmatter's `name` and `description` onto the resource's fields of the same names, and says servers MAY expose additional frontmatter fields through `_meta`. Doing so is optional.

When implementations use `_meta` keys for skill resources, they SHOULD use this reverse-domain prefix:

```
io.modelcontextprotocol.skills/
```

Since SEP-2640 records the design as accepted, the current MCP specification holds the authoritative requirements.